After loading a backup of self-hosted Claude Managed Agents into a second database, you need the server to use that data without editing any connection settings. Renaming achieves this. The live database moves aside under its old name plus the suffix `_upgraded`, where it still occupies disk, and the restored copy receives the name that your settings already point to. This exchange of names is called swapping the databases.